**The `/contact_center/roles/{roleId}/users` path**

`/contact_center/roles/{roleId}/users` is where the Zoom Contact Center API manages role membership, meaning which users hold a role. GET lists the users of the role and POST assigns the role. Unassigning takes DELETE with a `{userId}` added to the path. The partner-built Zoom plugin in anthropics/knowledge-work-plugins records three operations:

```
GET    /contact_center/roles/{roleId}/users            getRoleUsers
POST   /contact_center/roles/{roleId}/users            assignRoleUsers
DELETE /contact_center/roles/{roleId}/users/{userId}   deleteRoleUser
```